A screenwriting tool loads several full drafts into each request. Its developer assumes that only an expensive model can hold that much text and has ruled out the cheaper ones without looking.

Size limits do not separate the four compared Claude models. Each offers a 1M-token context window and 128K max output on the synchronous Messages API. Base price per million input/output tokens does separate them, from most to least expensive:

1. Claude Fable 5.2: $8 / $40
2. Claude Opus 5.6: $4 / $20
3. Claude Sonnet 5.6: $2 / $10
4. Claude Haiku 5.5: from $0.10 / $0.50

Drafts that stay within Fable 5.2's 1M-token limit face the same limit on the other three. The developer can put all four back on the shortlist and weigh price alongside latency, default effort and knowledge cutoff, where they also differ.